**Five long stories against a 4096-token cap**

Five stories of at least 1000 words apiece did not fit in a reply capped at 4096 tokens: generation ended midway through story number five, and the response gave `max_tokens` as its `stop_reason`, the field explaining why Claude stopped. The request below, written for the Anthropic Python SDK and the legacy Claude Haiku 4.5, is the one used in the May 8, 2024 Claude Cookbook notebook titled "Sampling responses from Claude beyond the max tokens limit".

```python
import anthropic

client = anthropic.Anthropic()
MODEL_NAME = "claude-haiku-4-5"
message = client.messages.create(
    model=MODEL_NAME,
    max_tokens=4096,
    messages=[
        {
            "role": "user",
            "content": """
Please write five stories. Each should be at least 1000 words. Number the words to make sure you don't lose track. Make each story about a different animal.
Put them in <story_1>, <story_2>, ... tags
""",
        },
    ],
)
```